**We're already listed in Anthropic's directory and want to rewrite our tool descriptions and move to a new endpoint. Do we have to tell anyone?**

Yes, if the changes are material. After your Software is included in a Directory, the Anthropic Software Directory Policy requires you to notify Anthropic of material changes to its functionality, tool or capability descriptions, data practices, or connected endpoints. Your plans touch two of those four categories. Anthropic may re-review material changes.

Other obligations continue alongside this one. Developers must maintain their Software and address issues within reasonable timeframes. They must also agree to the Software Directory Terms and follow the design guidelines that Anthropic publishes for Software.